**Q: I assumed the MCP Tasks extension would stay an optional add-on forever. Is that right?**

No. The Model Context Protocol (MCP) Tasks and Events Working Group has both the stabilization of the `io.modelcontextprotocol/tasks` extension and its promotion into the core MCP protocol in its scope. Tasks is MCP's foundation for durable asynchronous execution. The charter names three activities as part of that work: collecting implementation feedback, resolving ambiguities, and evaluating proposed changes to the Tasks lifecycle. If you have implemented Tasks and found unclear lifecycle behavior, or want to propose a lifecycle change, that falls within what this working group is chartered to consider.